Datadog, Notion, and Slack joined Asana, Atlassian, Canva, Figma, Granola, Linear, and Supabase as tools whose Claude connectors admins could authorize centrally, according to an Anthropic update of August 24, 2026. Exa, Miro, and Zoom were described as coming soon on that date. The same update said that the feature behind this, enterprise-managed authorization for MCP (Model Context Protocol) connectors, was now generally available.